Claim-by-claim verification is a form of verifying with citations in which Claude checks its own response after generating it. Claude looks for a supporting quote for each claim and must retract any claim that has none. A press release prompt shows the technique, with `{{DOCUMENTS}}` standing for the supplied material:

```text
Draft a press release for our new cybersecurity product, AcmeSecurity Pro, using only information from these product briefs and market reports.
<documents>
{{DOCUMENTS}}
</documents>

After drafting, review each claim in your press release. For each claim, find a direct quote from the documents that supports it. If you can't find a supporting quote for a claim, remove that claim from the press release and mark where it was removed with empty [] brackets.
```